Five close days after month-end, preceded by preparation in the month's final 2-3 business days, make up the timeline that Anthropic's finance plugin uses for closing the books. Counting starts at T+1, the first business day once the month has ended, and runs to T+5. Journal entries are finalized at the soft close on the fourth day, and financial statements at the hard close on the fifth. This schedule is the checklist of the `close-management` skill in the knowledge-work-plugins GitHub repository.